A help desk technician gets a ticket from a data scientist who says a transfer from the training server took ages last week and who can't remember which file it was. The technician goes looking for a download history in Claude Desktop.

No such history exists: Claude Desktop's logs and telemetry keep no list of the files that users downloaded from a remote host. What the technician can read is `ssh.log`, in the device's logs directory. It names the hosts that Claude Desktop connects to. When `remoteFileDownloads`, the key that chooses which files users can download, is `all`, `ssh.log` also records each copy's size and duration.

With `all` in effect on the scientist's device, the technician can confirm the host and compare sizes with durations to look at the slow copy. The name of the file has to come from somewhere other than Claude Desktop's logs.